A backend developer named Tomasz keeps a log of failed calls from the finance tool that raises teammates' Claude spending caps. The log records only status numbers, so he began matching text fragments in the raw response to tell failures apart.

The Claude API offers a structured place to look. When the Approve Spend Limit Increase Request endpoint (`POST /v1/organizations/spend_limit_increase_requests/{spend_limit_increase_request_id}/approve`) returns an error specific to it, the code is the value of `error.details.error_code` in the response body. Tomasz parses the JSON body, goes into `error`, then `details`, and reads `error_code`. For this endpoint the specific code is `sandbox_egress_restricted`, which accompanies HTTP status 403. Logging that nested field next to the status replaces his text matching. General HTTP errors, which any method of the Claude API can return, remain possible and still need handling.